**Deep work on the task without the extra reviews**

A team building a route optimization engine runs Claude Sonnet 5.5 at `max` effort, a Claude API level at which the model is especially thorough. They value that care on the algorithm, but the agent keeps spawning reviewer subagents after the job is finished.

This system prompt text aims the thoroughness of `xhigh` and `max` at the task itself:

```text
When the work the user asked for is done and its checks pass, stop and report. Don't start extra rounds of review or hardening on your own, and don't launch reviewer subagents unless the user asked for a review. If you think a deeper review is worth doing, say so at the end.
```

In coding tests at `max` effort, it stopped Claude Sonnet 5.5 from launching reviewer subagents and lowered session cost by about a third, with quality unchanged. Review rounds that the main agent starts itself become less frequent, though some still occur.